Reviewing a pull request, Oleg finds that Claude Code placed three new endpoints in one file in an unexpected folder. He had told it to follow good practice for routes, so he is annoyed, until a colleague asks what that instruction would look like when done correctly and he cannot say.

The rule sits in CLAUDE.md, the guidance file Claude loads at launch, and it fails the way most rules fail: it is vague. If Oleg cannot check whether a rule was followed, Claude cannot either. He rewrites it:

- **Vague:** "Follow best practices for API routes."
- **Specific:** "Put new API routes in src/api/handlers, one per file."

With the second wording, a glance at the result shows whether it was done right. Oleg applies that same test, specific and checkable, to every other rule in the file.